**`/output-style`, `/config` and `outputStyle` in Claude Code**

`/output-style` and `/config` are the two in-session commands that select an output style in Claude Code, and `outputStyle` is the settings key that does the same job. An output style is a set of instructions adjusting how Claude works, and all three routes accept built-in as well as custom styles. Styles stored in `~/.claude/output-styles/` are available in every project on the machine. When a project style has the same name, Claude Code uses the project's style.